**Prompt additions on Claude Fable 5.2: selection and measurement**

Prompt additions are the suggested pieces of system prompt text that address particular Claude Fable 5.2 behaviors, such as early stopping or hard-to-follow reports. Each one is meant for a behavior that the developer has actually observed. They go in singly, never as a batch, and two things are measured for each on the developer's own tasks: its effect and its token cost. Such changes should be made in new conversations only.